When a Claude outage is critical to a business, the state of the platform can be checked at any time on Anthropic's status page. A quicker way to get help also exists, though it is limited by plan and role. An organization owner or admin whose Enterprise plan qualifies will find prioritized options in the support messenger.